**Q: If I switch on sharing in our Claude organization, does that let people push skills to the whole company library too?**

No, that's a separate control. Two independent toggles govern user-to-user sharing of skills and plugins:

- **Skill sharing** lets users share an item with specific colleagues.
- **Share with groups** lets users share an item with an entire group.

With either one, recipients see the item in the **Shared with you** section of their skills list.

Adding items to the organization library is controlled by the **Publishing** setting, found on the "Policy" tab of Organization settings > Plugins & skills. Organization-wide skill management is available on Claude Team and Enterprise plans.